Raw footage from an event, a product walkthrough or a day of vlogging still has to be edited before it becomes a finished video. The Claude marketplace lists a plugin for that work, an AI video editor whose described output ranges from social clips and highlight reels to product demos, vlogs and event recaps. The plugin is called Cardboard, and its marketplace page carries an "Add to Claude" button.